**Q: I assumed my Claude batch output would stay on the API indefinitely, or at least for a month after the job finishes. How long do I really have to fetch it?**

Results from the Message Batches API (asynchronous processing of Messages API requests) are available for 29 days. The clock starts when the batch is created, so counting from the moment it finished would overestimate your window. A batch that takes many hours to process has already used part of those 29 days by the time it ends. If you need the responses for longer, read them within the window and save them yourself. With the Python SDK, you read them by iterating over `client.messages.batches.results(message_batch.id)`, where `message_batch` is the object returned when you created the batch.